**Following team-level Claude Code changes in the compliance feed**

Changes to shared Claude Code resources are visible through the Compliance API endpoint `GET /v1/compliance/activities`. An update to team memory shared with the organization is filed as `claude_code_team_memory_updated`, while adding or removing an RBAC group on the team-memory access control list is filed as `claude_code_team_memory_acl_updated`. Creating, updating or deleting a team onboarding guide uses a single type, `claude_code_team_onboarding_guide_updated`. When the organization's entire Claude Code usage data is deleted from its usage analytics, the record is `claude_code_usage_data_deleted`.